A computing-cluster administrator reruns a published benchmark on his own install and gets 0.82 where the table says 0.83. He needs the exact setup to decide whether something is broken.

The benchmark is the back-test in Binder Gauntlet's `backtests.md`, in Anthropic's anthropics/life-sciences repository. Twenty-six public sequences went through the screen exactly as `rubric.md` Part 3 describes it, using three programs: ESMFold2 in its fast single-sequence configuration, ESMFold2 in its full configuration with the target's alignment, and Protenix with the target's alignment. All ran against the same 115-residue PD-L1 construct (UniProt Q9NZQ7, residues 18–132). The programs were run in accelerated open builds, and the page warns that other builds of the same programs may give values that differ in the second decimal. A gap of 0.01 is that kind of difference.